"What do I pass to the constructor now that the key is gone?" asks the maintainer of a Python garden-planning assistant. Its VM runs the Idira Secure Workload Access (SWA) Agent, and spiffe-helper keeps a current JWT-SVID (a short-lived identity token) in a file.

With Workload Identity Federation in this file-based setup, the answer is nothing. The Anthropic Python SDK reads the token from the path in `ANTHROPIC_IDENTITY_TOKEN_FILE` and picks up `ANTHROPIC_FEDERATION_RULE_ID`, `ANTHROPIC_ORGANIZATION_ID`, `ANTHROPIC_SERVICE_ACCOUNT_ID`, and `ANTHROPIC_WORKSPACE_ID` from the environment.

```python
import anthropic

client = anthropic.Anthropic()

message = client.messages.create(
    model="claude-opus-5-6",
    max_tokens=1024,
    messages=[{"role": "user", "content": "What grows well next to tomatoes?"}],
)
print(next(block.text for block in message.content if block.type == "text"))
```

The code has to run where the workload runs, with those variables set and the token file readable by the workload.